**Where in the response do the page text and fetch time live after Claude uses web fetch?**

Both are in the `web_fetch_tool_result` block of the Messages API response. It follows a `server_tool_use` block whose `name` is `"web_fetch"` and whose `input` holds the `url`. The result's `tool_use_id` equals that block's `id`.

```json
{
  "type": "web_fetch_tool_result",
  "tool_use_id": "srvtoolu_01234567890abcdef",
  "content": {
    "type": "web_fetch_result",
    "url": "https://example.com/article",
    "content": {
      "type": "document",
      "source": {
        "type": "text",
        "media_type": "text/plain",
        "data": "Full text content of the article..."
      },
      "title": "Article Title",
      "citations": { "enabled": true }
    },
    "retrieved_at": "2025-08-25T10:30:00Z"
  }
}
```

For a text page, read the text from the nested `document` block's `source`, which has type `text` and `media_type` `text/plain`. The `title` is on the document, and `retrieved_at` records when the content was retrieved.